**BetaComplianceReviewMessageContent**

`BetaComplianceReviewMessageContent` is the type that Anthropic's beta Compliance review API uses for the stored copy of one call. It is part of the review API, where an organization gets a message that Anthropic flagged for it, including the request and response. The API reference defines the type with exactly one listed variant:

```
BetaComplianceReviewMessageContent = BetaComplianceReviewCreateMessageContent
```